Claude Code's sandboxing, introduced by Anthropic on October 8, 2025, is built on operating system-level features and rests on two boundaries. Filesystem isolation ensures that Claude can only access or modify specific directories, which Anthropic calls particularly important in preventing a prompt-injected Claude from modifying sensitive system files. Network isolation ensures that Claude can only connect to approved servers, which prevents a prompt-injected Claude from leaking sensitive information or downloading malware.